# Passing Arguments to a Claude Code Slash Command

A slash command in Claude Code is a Markdown file holding a prompt that Claude executes when the command is invoked. The command-development skill in Anthropic's plugin-dev plugin (repository anthropics/claude-plugins-official) describes three ways for such a prompt to receive what the user types after the command name.

The simplest is `$ARGUMENTS`, a placeholder that captures all of the arguments as a single string.

```markdown
---
description: Fix issue by number
argument-hint: [issue-number]
---

Fix issue #$ARGUMENTS following our coding standards and best practices.
```

Typing `/fix-issue 123` expands this to "Fix issue #123 following our coding standards...", and `/fix-issue 456` puts 456 in the same place.

When each value has its own role, the positional placeholders `$1`, `$2`, `$3` and so on capture the arguments individually. The skill's pull request example reads:

```markdown
Review pull request #$1 with priority level $2.
After review, assign to $3 for follow-up.
```

With `/review-pr 123 high alice`, the number 123 fills `$1`, the word high fills `$2`, and alice fills `$3`.

The third approach mixes positional arguments with whatever remains on the line. The skill illustrates it with a deployment prompt:

```markdown
Deploy $1 to $2 environment with options: $3
```

Invoked as `/deploy api staging --force --skip-tests`, it expands to "Deploy api to staging environment with options: --force --skip-tests". In this example the first two placeholders each take one word, while `$3` takes both trailing flags.